**The argument to `ctx.report_progress(...)`**

`await ctx.report_progress(...)` in the MCP Python SDK sends a progress update, a short message on how far along a tool is, where `ctx` is the tool's `Context` parameter. The argument is a number that shows how much work is done so far. A tool that copies files could send 1 after the first file and 2 after the second. An integer or a decimal works, on the condition that the number goes up with every call.

```python
await ctx.report_progress(1)  # first file copied
await ctx.report_progress(2)  # second file copied
```